**Workflow and agent instruction files need their own rule**

Grace leads a web team and assumed that edits to CI workflows and `CLAUDE.md` get extra scrutiny automatically. In Claude Approvals, the built-in list of protected files (files that control how pull requests are reviewed) holds only policy files, everything under `.claude/classifiers/`, the root `REVIEW.md`, `.gitmodules`, `.gitattributes`, symlinks, submodule pointers, and files named `CODEOWNERS`. Nothing outside that list should be assumed protected.

She should write a rule in `.claude/approvals.yml` for the files that matter to her, such as the `.github` folder, `CLAUDE.md`, `AGENTS.md`, `.mcp.json`, and the rest of the `.claude` folder:

```yaml
# in .claude/approvals.yml, under rules
  - purpose: "Workflow and agent files take two people."
    paths: [".github/**", "CLAUDE.md", "AGENTS.md", ".mcp.json", "**/.claude/**"]
    nested: inherit
    verdict: { claude: comments, seats: 2 }
```

Once the policy is enforced, `nested: inherit` keeps the rule in force in subdirectories that have their own policy file.